**When a tool's schema changes in a running Claude conversation**

A plugin update gives an existing tool a different `input_schema` while a conversation is in progress. Editing the entry in `tools` can make later thinking invalid on Claude models with preserved thinking, and the request can then get a 400 error. Appending avoids that: the application leaves what it already sent untouched and writes the new definition into a system message at the end. A tool that nobody knew about at the start is handled the same way. The definition sits in a `tool_addition` block, which for this use requires the `inline-tools-2026-09-15` beta header.